**Seeing which file changed when you registered an MCP server**

To learn which configuration file Claude Code wrote when you registered an MCP (Model Context Protocol) server, read the terminal output from the registration itself. A confirmation appears first, stating the server's name, its URL, and the config it joined, for example `Added HTTP MCP server claude-code-docs with URL: https://code.claude.com/docs/mcp to local config`. The file is identified right after that, on the `File modified:` line. Both lines are printed by `claude mcp add`.